**I've always assumed every Claude model has a long ID with a date on the end. Where do I find the dated IDs for the current models?**

That assumption doesn't match the current lineup. On the Claude API, the identifier to use for each current recommended model is its alias, the short undated name such as `claude-opus-5-6` for Claude Opus 5.6 or `claude-fable-5-2` for Claude Fable 5.2. Of the 18 current models, only Claude Haiku 4.5 has a separate dated full ID listed: `claude-haiku-4-5-20251001`, next to its alias `claude-haiku-4-5`. The other 17 are listed by alias alone. Don't append a date to an alias to build an ID yourself, because incorrect model IDs cause API errors.